To save a Zoom cloud recording before it auto-deletes, an app can act at once or act on a timer. Acting at once means listening for Zoom's `recording.completed` webhook event and archiving what it delivers:

```javascript
if (req.body.event === 'recording.completed') {
  await archiveRecording(req.body.payload);
}
```

Acting on a timer means letting a scheduled job download recordings in batches. These two approaches are labeled Option 1 and Option 2 in the Recording & Transcription guide of the partner-built Zoom plugin for Claude (anthropics/knowledge-work-plugins).